# Decision guide: what a Compliance API activity does and does not establish

Each question below is answered by an activity type from `GET /v1/compliance/activities`, within stated limits.

**Did someone halt a move of Claude Design projects to claude.ai artifacts?**
Look for `design_systems_migration_stop_requested`. It establishes that a member asked for the migration to stop before its end, and that no further projects started publishing from that point. It does not establish that all publishing ceased at once, since projects already being published continue uninterrupted.

**How many times was a stop attempted?**
This type cannot say. Only accepted requests are recorded, with a maximum of one for each migration.

**Which migration was stopped?**
Read `design_systems_migration_id`, for example "dsmg_01HX...". It is the identifier given by the migration's `design_systems_migration_started` activity.

**Was a desktop extension removed entirely, or just one release?**
Use `desktop_extension_deleted`, which records deletion either globally by an admin or within an organization by an org owner. A value in the optional `version` field names the single version deleted. Null is used when every version was deleted.

**Did an allowlist addition come with a legal attestation?**
Check the optional `attestations` array on `desktop_extension_allowlisted`. An empty array means that the request carried none. Otherwise each entry has a `type` and a `content_hash`. One type is "safe_for_phi", meaning that the HIPAA notice shown for the change was accepted.

**Which version of the legal text was accepted?**
`content_hash` is a digest of the accepted text and identifies its version. Treat it as a report from the actor's client, because it is not verified against a known document.